`server.py` is the HTTP server for the Python Claude Agent SDK agent in the Claude Cookbook recipe "Hosting your agent", and it is shared by the Docker, Modal and Kubernetes tiers. Its bearer token check is conditional: it enforces a token only when the `AGENT_AUTH_TOKEN` environment variable is set. The Modal deployment sets that variable because it has no gateway. The Docker and Kubernetes tiers, which assume an authenticating gateway in front, are unaffected by the addition.